**Since a grader decides when outcome work is done, shouldn't its verdict event be what ends my drain loop?**

No, because a verdict isn't always final. In Claude Managed Agents (beta), the grader emits `span.outcome_evaluation_end` each time it finishes scoring an iteration. When the `result` is `needs_revision`, the agent starts another iteration and the session keeps running, so a loop gated on that event alone quits early.

A drain loop (the code that reads the event stream until work stops) uses the same idle gate with outcomes as without them. In TypeScript:

```typescript
if (event.type === 'session.status_idle' && event.stop_reason?.type !== 'requires_action') {
  break;
}
```

The second condition keeps the loop alive when the session is idle only because it's waiting on your client. Read the evaluation events for their `result` and `explanation`, and let the idle gate decide the exit.